# Review notes: a team runbook for failed `claude purge` runs

A teammate drafted this runbook entry for Claude Code:

> If `claude purge` fails, run it again. If you're on an old version, also delete everything in `~/.claude/projects/`, `~/.claude/tasks/`, `~/.claude/debug/` and `~/.claude/file-history/`.

**Comment 1: describe the failure.** `claude purge` deletes the local state Claude Code stores for a project. When some items can't be removed, it prints `Couldn't delete` along with a list of them. The entry should quote that message and tell readers to keep the list, since every later step works from it.

**Comment 2: "old version" is too vague.** The cutoff is v2.1.339, and it refers to the Claude Code version that performed the failed purge. A failure on an earlier version calls for manual deletion in addition to the rerun. The manual step is not prescribed for a failure on v2.1.339 or later.

**Comment 3: "everything" is far too broad.** The four directories are correct, but the manual cleanup covers only the paths named in the `Couldn't delete` list that sit inside them. Wiping `~/.claude/projects/` would cost resume, continue and rewind for past sessions, plus auto memory for every project. Wiping `~/.claude/tasks/` would remove task lists that are still in use.

**Suggested rewrite:**

> When `claude purge` prints `Couldn't delete`, fix the cause or follow the instructions shown for each listed item. Then rerun the same command, adding the project's path if you chose the project from the interactive list. If the failed run was on a version before v2.1.339, also manually delete any listed paths inside `~/.claude/projects/`, `~/.claude/tasks/`, `~/.claude/debug/` or `~/.claude/file-history/`.